A culinary school's developer sends Claude a course booklet as a PDF and asks for quoted evidence. Answers drawn from paragraphs have quotes, but nothing from the knife-cuts diagram is ever quoted. He also tucked "Spring term, room 12" into the document's label, and that never appears as a quote either.

Both results follow from how citations work in the Claude API. Citations return quotes and their locations, and Claude can cite only the text in a document block's `source`. It can't cite:

- the `title` field, even though Claude reads it
- an image, including an image inside a PDF
- a scanned PDF with no text in it

To make the room number quotable, he should move it out of `title` and into the document's text. The diagram's content likewise has to exist as text in the `source` before Claude can cite it.